**A valid token that still gets refused**

Mei's team built its own proxy for model traffic at a construction group. She is sure the token is right, yet the test request from the Office assistant setup comes back unauthorized.

The likely cause is the header. The Claude Office add-in, configured with Anthropic's claude-for-msft-365-install plugin, sends the gateway token this way by default:

```
x-api-key: <token>
```

LiteLLM, Portkey and Kong accept that out of the box. Some gateways expect this instead, which is common for custom or enterprise gateways:

```
Authorization: Bearer <token>
```

For those, the admin sets `gateway_auth_header=authorization`.

An admin who is unsure runs the smoke test in Step 6 of the setup wizard with `x-api-key` first. A 401 with "no Authorization header" in the gateway logs means that `authorization` is needed. Mei checks her logs for that message, and if it appears she sets the key.